Server-managed settings in Claude Code were changed in version 2.1.218, released July 22, 2026, to interrupt users less often. Benign feature toggles and cost toggles delivered that way no longer triggered the settings-approval prompt, the dialog that asks for settings to be approved. The change was described for those benign toggles specifically.